`WebSearchTool20260318` and `WebSearchTool20250305` are both web search tool classes in the Anthropic C# SDK for the Claude API, and they serve different targets. The first offers dynamic filtering and is meant for Claude 4.6 and later models, Fable and Mythos included. The second covers older models, Vertex, and Foundry deployments hosted on Azure. Web search is a non-beta feature, so it goes through `client.Messages.*`, with the tool wrapped in a `ToolUnion`.

```csharp
Tools = [new ToolUnion(new WebSearchTool20260318())]
```